A friend who runs a small online candle shop asked what kind of company uses Anthropic's Claude to help merchants like her make sense of their numbers. One example is Triple Whale, which Anthropic profiles in a Claude Platform case study. Triple Whale is a small ecommerce company based in North America. It builds AI agents on Claude, and those agents automate complex analyses for brands of all sizes, so a one-person shop and a large retailer are both within its intended audience. The agents cover customer acquisition, customer retention, conversion strategies and operations, which are the areas the candle seller was asking about. In this arrangement Triple Whale builds the agents that brands use, and Claude is the model powering them.